**Zero data retention means Anthropic can never keep any of our prompts under any circumstances, correct?**

Not quite. Two exceptions apply to Claude API data even when your organization has zero data retention (ZDR) or a HIPAA arrangement in place. Anthropic may keep data where the law requires it, and it may keep data that its automated trust and safety systems have flagged. When a chat or session is flagged, Anthropic may retain its inputs and outputs, meaning your prompts and Claude's responses, for up to 2 years.